**Three models, nearly the same price for repeated context**

A sports-statistics chatbot resends the same season data with each fan's question, so most of its input is billed as prompt cache reads. Comparing Claude models, the developer divides every input price by ten and concludes that the pricier models are far costlier for this traffic.

That shortcut holds only for some models. A cache read costs 10% of the base input price on Claude Sonnet 5; 5% on Claude Opus 5.6, Opus 5.5, Sonnet 5.6, and Sonnet 5.5; and 2.5% on Claude Fable 5.2, Mythos 5.2, Fable 5.1, and Mythos 5.1.

Per million tokens, that gives $0.20 on Claude Sonnet 5 (10% of $2), $0.20 on Claude Opus 5.6 (5% of $4), $0.20 on Claude Fable 5.2 (2.5% of $8), and $0.10 on Claude Sonnet 5.6 (5% of $2). Each model needs its own percentage.